Reporting Claude API usage for particular keys or workspaces starts with their IDs. Look up key IDs (`apikey_...`) with List API Keys, and find workspace IDs (`wrkspc_...`) in the Claude Console or through List Workspaces. A Claude Console organization then passes them to the legacy Usage and Cost API, one parameter per ID, as in this cURL request:

```bash
curl "https://api.anthropic.com/v1/organizations/usage_report/messages?\
starting_at=2025-01-01T00:00:00Z&\
ending_at=2025-01-08T00:00:00Z&\
api_key_ids[]=apikey_01Rj2N8SVvo6BePZj99NhmiT&\
workspace_ids[]=wrkspc_01JwQvzr7rXLA5AGx3HKfFUJ&\
workspace_ids[]=wrkspc_01XYZ789ABC123DEF456MNO&\
bucket_width=1d" \
  -H "anthropic-version: 2026-10-21" \
  -H "x-api-key: $ANTHROPIC_ADMIN_KEY"
```

The filters are named `api_key_ids[]` and `workspace_ids[]`.